**I mark a web search as failed whenever its `outcome` is missing. A colleague says that's wrong. Is it?**

Your colleague has a point. In Claude for Foundation Models, the beta Swift package for Apple's Foundation Models framework on the OS 27 betas, a missing `outcome` from `claudeServerToolActivity(for:)` can simply mean that the result is elsewhere in the transcript. When the model calls a server tool (run by Anthropic) and one of your client-side tools (run on the device) in the same turn, the server tool's result can arrive in a later response. The per-segment method then returns the call without an `outcome`. In that situation, only `session.transcript.claudeServerToolActivities`, which lists every server tool call in the conversation, pairs the call with its result.